On the train home, a staff scientist at a biotech startup thinks of an experiment, and by morning she is ordering reagents. She notices that every paper she has read since seems to confirm it.

That pattern is the trap "Jumping on the First Idea," described in the scientific-problem-selection skill of Anthropic's Bio-Research plugin. The warning is against treating ideas with reverence instead of skepticism, because confirmation bias sets in quickly. The skill's better approach is to treat new ideas like leeches trying to steal one's time and to look for the warts. It also advises developing several ideas in parallel in order to comparison shop among them. Its self-check gives her a number: has she critically evaluated at least 3-5 alternative approaches? With a single idea in hand, she has not.